The backend of a restaurant booking assistant restarts during every deploy. Its developer wonders whether notifications from Claude Managed Agents that hit the restart get another chance, and he is about to assume that Anthropic keeps trying until the server answers.

Managed Agents webhooks do retry, within a limit. Delivery makes up to three attempts per endpoint per event. Between attempts there is jittered exponential backoff, meaning randomized and growing waits, of between 5 and 120 seconds. A short restart may be covered by a retry, while a longer outage can use up all three attempts, after which the event is dropped.

One exception matters: a response that triggers auto-disable is never retried. If the deploy sends traffic to a maintenance page with a `3xx` redirect, the endpoint is disabled on that first attempt. He should keep restarts brief, avoid redirects, and dedupe on `event.id`.